**Q: Is it true that Intuit had never let customers work in their core books through an outside AI before the Claude plugin?**

A: Yes, by Anthropic's account. When the QuickBooks in Claude plugin launched on December 8, 2026, Anthropic wrote: "This is the first time Intuit has made it possible for its customers to work directly in their general ledger through an AI partner." The general ledger is the master record of a business's transactions, and the plugin gives Claude read and write access to it. The claim is specific to that ledger. An earlier QuickBooks connector for Claude already existed, and it covers reports, invoicing, and payroll lookups.